**Q: Does `granted_via` tell me which grant decided that a role gets `allow` versus `ask` on a connector?**

No. In an entry from the List Connector RBAC Roles endpoint (beta Connectors API, Claude Enterprise only), `granted_via` reports where a grant exists, not which grant set the `permission` level. It takes three forms:

- `connector`: the RBAC Role has a tool-access grant on this connector or on one of its tools.
- `all_connectors`: only the role's grant on all connectors grants this one.
- null: `permission` is `blocked` or `unknown`.

A role with both kinds of grant therefore shows `connector`, and that value alone doesn't reveal which of the two produced the level you see.